The `anthropic-beta` header of the Claude API's beta Update Google-Managed Project Data Controls endpoint takes an array of beta names, and the `anthropic-version` header is an optional string. The example request below sends the beta name `google-managed-data-controls-2026-09-01`, the version `2026-10-21`, and a bearer credential in `Authorization`:

```bash
curl https://api.anthropic.com/v1/organizations/providers/google/projects/$PROJECT_NUMBER/data_controls \
    -H 'Content-Type: application/json' \
    -H 'anthropic-version: 2026-10-21' \
    -H 'anthropic-beta: google-managed-data-controls-2026-09-01' \
    -H "Authorization: Bearer $ANTHROPIC_API_KEY" \
    -d '{}'
```